**The `REVIEW-CYCLE-INCOMPLETE` line**

`REVIEW-CYCLE-INCOMPLETE` marks a failed review run in the Claude Cookbook's scheduled repository reviewer, built on the Claude Agent SDK for Python. Each review run wraps its call to `run_review`, the function that executes one pass, in a catch for `ResultError`, which the SDK raises on a terminal error result such as exceeding `max_turns` or `max_budget_usd`. The handler prints one such line and re-raises, so execution stops short of any success line. Failures with no terminal result escape the catch and print no such line.